**Piping a downloaded file into a stream you already have**

Not every download ends up at a file path. A method may receive an `OutputStream` from its caller and need to fill it with a file from the Claude API. In the Anthropic Java SDK, that method opens the binary `HttpResponse` in try-with-resources, takes its body and passes the target stream to `transferTo`.

```java
void writeFile(AnthropicClient client, OutputStream out) {
    try (HttpResponse response = client.files().download("file_abc123")) {
        response.body().transferTo(out);
    } catch (Exception e) {
        throw new RuntimeException(e);
    }
}
```

Passing `Files.newOutputStream(Paths.get(path))` as the target writes the content to a file.